**Q: I filled in `NODE` once in our egress check script and figured I could reuse the file for every test pod. Is that fine?**

It isn't. In `egress-check.sh`, which tests the egress rule on self-hosted Claude Code runners behind the self-hosted Agent Proxy (public beta), a pod or container needs `NODE` set before each run, once that pod or container is running.

List the addresses of its node or host, including each IPv6 address there other than `::1`. Leave out prefix lengths, and finish with an open port:

```bash
NODE='10.0.0.5 fd00::5 fe80::1%eth0 10250'
```

An `fe80::` address also ends with `%` and the pod's or container's interface name. The script then checks that each address is blocked on that port. A runner directly on a VM uses `NODE=none` instead.